**Q: QuickDesign skill: when is Claude allowed to use Seedance 2.0 image-to-video?**

Only two situations qualify under the skill's model card for `seedance-2.0-i2v`. One is that the user has named the model explicitly, for example by saying "use i2v". The other is that `seedance-2.0-r2v`, the reference-to-video model that serves as the skill's default for UGC, is unavailable or inactive in the model registry. Its status is checked with this command:

```bash
quickdesign video models
```

Outside those two cases the card's answer to when i2v should be used is "Almost never," and the QuickDesign skill sticks with R2V.